**The workspace requirement for CMEK on Claude Platform**

A workspace that retains data is a prerequisite for customer-managed encryption keys (CMEK) with Google Cloud KMS on Claude Platform. A new workspace is the ideal choice, since any existing data stays under Anthropic's key. Claude Enterprise carries a different prerequisite: the administrator should know beforehand which features turn off or change once CMEK is in use.